# Questions and answers about listing Claude models

**I called `GET /v1/models` on the Claude API and got 20 items. Is that everything?**
Not necessarily. Twenty is the default for the `limit` query parameter, which sets the items per page. Any value from `1` to `1000` is allowed. The response's `has_more` field says whether further results exist in the direction you requested.

**How do I ask for page two?**
Use a cursor, which is the ID of an object in the list. Passing `after_id` returns the page that immediately follows that object, and `before_id` returns the page that immediately precedes it. Both are optional. The response supplies `last_id` for use as `after_id` and `first_id` for use as `before_id`.

**Which headers does the endpoint define?**
List Models accepts `anthropic-version` and `anthropic-workspace-id`. Both are optional strings.

**A model is in the list. Can my new project adopt it?**
Check its `lifecycle` field. An `active` model is available for use, open to new adopters and not scheduled for retirement; `active` is also the field's default. A `deprecated` model remains callable for organizations that already have access, but it is closed to new adopters and headed for retirement.

**Why would the catalogue contain a model that cannot be called?**
A `retired` model is no longer available, and inference requests naming it fail. Its entry remains as the historical record of the retirement. It appears in results only when the `lifecycle[]` query parameter explicitly includes `retired`.